**The plugins dialog in the Claude Code VS Code extension and `userConfig`**

The plugins dialog in the Claude Code VS Code extension lets a user install a plugin. Once the installation is done, a form asks for some of the values that the plugin declares in its `userConfig` manifest key. An option appears in that form when three things hold: it isn't set yet, it is marked `required`, and it has no `default` value.